**Four requirements for storing an EFS transcript**

For a transcript to be written under `transcripts/*` in a customer-held Amazon S3 bucket with Enterprise Frontier Safeguards (EFS), the `s3:PutObject` request has to satisfy four conditions. It asks for SSE-KMS encryption (`aws:kms`). It gives the full ARN of this bucket's KMS key. It includes `If-None-Match`, so an object name already in use causes S3 to refuse the write. Finally, the transcripts role must be acting with the source identity `anthropic-efs-transcripts`. The Terraform copy that shows these rules is for review, and the file a customer runs comes only from the **Connect storage** dialog box.